When `lizard` is not installed, the code-modernization plugin's `assess --portfolio` has to estimate complexity from counts of decision keywords. When `scc` and its alternative `cloc` are absent, the assess step gets lines of code and complexity from `find` + `wc`, which makes the COCOMO index coarser. To catch these degradations early, the plugin for Claude Code has Claude look for the tools using `command -v` and supply an install one-liner suited to the platform for each missing one. That work is Check 2 of the `modernize-preflight` command.